Evaluation of Agent Skills should be a requirement ahead of any production deployment. A Skill, which is a directory of instructions and resources for Claude, can degrade an agent's performance by triggering incorrectly, conflicting with other Skills, or providing poor instructions. Enterprises should therefore set approval gates on five dimensions: triggering accuracy, isolation behavior, coexistence, instruction following, and output quality.